**Why correct message formats are not the whole job**

A server can parse every request properly and return well-formed verdicts, yet still be unfinished as an Inference hooks integration. It also has to check that each incoming request is validly signed, and it has to account for how the feature runs in practice. For instance, sustained failures attributable to the server trip a circuit breaker, after which the server is no longer contacted for enforcement. The first duty is called signature verification, and the second falls under operational semantics. Both belong, with the request and verdict schemas, to building the AI security server for this Claude Enterprise-only feature.